**Where are batch and caching rates for Claude models listed? Need more than the headline input/output numbers.**

Use the Claude Platform Pricing page at https://platform.claude.com/docs/en/about-claude/pricing. It carries the full price list, and that list includes the batch discounts and the prompt caching rates alongside the base prices.

For Claude Mythos 5 specifically, the base price is $10 per million input tokens and $50 per million output tokens. Batch API requests get a 50% discount on input and output. A 5-minute cache write costs $12.50 per million tokens, a 1-hour cache write costs $20, and a cache read costs $1. Cache read pricing differs from model to model, so look up each model you plan to use on the Pricing page instead of reusing one model's rate.